Thirty seconds is the longest that a key can be held in one `hold_key` call of the Claude Messages API browser toolset, and zero is the lowest value allowed. That range applies to the numeric `duration` field, which is counted in seconds. Alongside it, the `text` string says which key or chord is held, and a `tab_id` may be added but is optional. Together these three fields make up the `BrowserHoldKeyInput` object. An input at the upper limit looks like this:

```json
{
  "text": "Return",
  "duration": 30
}
```